**Q: My Claude Code sessions get sluggish and pricey after a few hours. What's going on, and can I do anything about it?**

Long sessions accumulate weight, according to Anthropic's April 2026 guide to Claude Code subagents. Every file read and every tangent explored stays in the context window, which slows responses and drives up token costs. Subagents address this by moving side tasks out of the main session. A subagent is an isolated Claude instance with its own context window that returns only its result. The guide's example is building a feature in a large TypeScript monorepo, where side jobs such as tracing how a service handles auth or finding a date-formatting util don't need the full project context and add noise to the main session.